Fibery is a plugin listed in the Claude marketplace on claude.com, at claude.com/marketplace/plugins/fibery. According to its listing, the plugin does two jobs. In the first, a user describes how their company, team, shop or club works, and the plugin gets that way of working running in Fibery. In the second, it audits the user's Fibery workspace. The marketplace page offers an "Add to Claude" link for adding the plugin.